While talking through a refactor, a frontend developer opened the model picker in Claude Code, and the recording ended. Her colleague saw his recording end when he disconnected his only terminal from a session that kept running.

Both were using tap mode in Claude Code CLI voice dictation, in which one press of `Space` starts recording. Each got a different footer message. Hers read `dictation stopped: the prompt lost focus`, which appears when a panel such as the model picker opens or when the user opens the transcript viewer. His case produces `dictation stopped: the terminal detached`, which means that the last remaining terminal detached from a background session.

When a tap-mode recording stops by itself, the words stay in the prompt unsent. They can press `Enter` to send, or, with the words unedited, tap `Space` at the end to continue.